**Q: Why did Cognition's engineers stop listening to AI models during incident triage, and what changed with Claude Fable 5?**

In Cognition's experience, models before Claude Fable 5 tended to stay at the surface of the logs instead of digging for the relevant line. Silas Alberti, Cognition's SVP of Research, said they would "confidently claim the first plausible thing they discover and then stop." Engineers learned to tune them out. Claude Fable 5 handled triage, the work of finding what caused an incident, in another way: it pinned down the root cause and said what it didn't know. According to Alberti, that behavior is what actually rebuilds trust.